**Doesn't a reopened stream replay what I missed?**

*I thought reopening the event stream of a Claude Managed Agents session would send me the earlier events again. In my Rust client they never show up. How do I get them?*

A stream doesn't replay. It delivers only events that come after you open it, so anything from the time you were disconnected has to be fetched separately. The Rust SDK reads a session's event history through the beta events resource:

```rust
let events = client.beta().sessions().events();
let history = events.list(&session.id).auto_pager();
```

After a drop, open the stream again with `events.stream(&session.id)`, go through this history, and pass over every event whose ID you have already handled.